A veterinary clinic's scheduling app needs recurring appointments. The developer's agent fired off helpers to design, code and review the feature all at once, so the reviewers had nothing to review and nobody knew which files mattered.

The description of the `Workflow` tool in Anthropic's orchestration mode example for the Claude API (Python, `claude-opus-5-6`) addresses ordering. The tool runs independent subtasks as parallel agents, so dependent stages belong in separate calls:

```python
"... and multiphase sequencing (understand, design, implement, and "
"review as separate workflow calls, reading results between phases). A useful default "
"is hybrid: scout inline first to discover the work-list, then fan out over it.\n\n"
```

Under multiphase sequencing, the design results get read before implementation begins, and review comes last. Under the hybrid, the main agent first looks through the scheduling code itself, lists the pieces to change, and then assigns them. Every added wave increases token usage.